**Design note: describing and observing MCP tools in a Python Claude Agent SDK application**

This application defines its own tools with the `@tool` decorator of the Python Claude Agent SDK and exposes them over MCP (Model Context Protocol). Three SDK features shape the design, and together they set the minimum version at 0.1.31.

**Tool metadata.** Each tool declares MCP tool annotations, which are metadata hints about the tool. Version 0.1.31 gave `@tool` an `annotations` parameter for hints like `readOnlyHint`, `destructiveHint`, `idempotentHint` and `openWorldHint`. The same release re-exported `ToolAnnotations` for convenience, so the import comes from the SDK package:

```python
from claude_agent_sdk import ToolAnnotations
```

**Connection health.** The application checks its MCP servers through `ClaudeSDKClient.get_mcp_status()`. This public method, added in version 0.1.23, reports MCP server connection status and avoids any access to private internals.

**Logging with hooks.** Hooks are callbacks tied to session events. The logger depends on fields that version 0.1.29 added to existing hook types. Both `PreToolUseHookInput` and `PostToolUseHookInput` gained `tool_use_id`, which the logger records before and after each tool call. `SubagentStopHookInput` gained `agent_id`, `agent_transcript_path` and `agent_type`, which the logger stores when a subagent stops.

**Available but unused.** Two output fields also arrived in 0.1.29: `additionalContext` on `PreToolUseHookSpecificOutput` and `updatedMCPToolOutput` on `PostToolUseHookSpecificOutput`. The current hooks only log, so they return neither field.